**Short form, clear field labels. Is there a quicker route in the pdf-viewer plugin than going through screenshots?**

There is, for simple, well-labeled forms. The view-pdf skill in Anthropic's anthropics/knowledge-work-plugins repository says that calling `display_pdf`, the tool that opens a PDF in the interactive viewer, with this setting prompts the user for values upfront:

```
elicit_form_inputs: true
```

The user is asked to fill the form fields before the document is displayed. This takes the place of the step-by-step visual workflow, in which Claude inspects the returned `formFields`, matches cryptic names to printed labels where necessary, gathers values, and then runs `fill_form` and `get_screenshot`.